**Save changes on a live app with invoiced billing**

**Save changes** in the Claude Console saves an edit to a live Linked billing app directly when the app's organization has invoiced billing (Anthropic invoices its API usage, and it buys no prepaid credits). Uploading or removing a logo also saves the change, at the time of that action. In either case, no domain check, confirmation, or review follows. Linked billing is part of the Claude Platform OAuth beta.